**`stream` changes what the tool runner yields**

`stream=True` (TypeScript: `stream: true`) is an argument to the tool runner, the helper in Anthropic's SDKs that can run the agentic loop for the beta browser and computer toolsets. With it set, each pass through your loop over the runner gives you a stream where you would otherwise get a message. It is also one of the two arguments for early start, next to `run_tools_eagerly=True` (TypeScript: `runToolsEagerly: true`).